**Documents Versus Procedures: Comparing Sections 10.1.1.1 and 10.1.1.2**

The NIH/FDA protocol template (FDA-Clinical-Protocol-Template.md) used by the clinical-trial-protocol skill in Anthropic's anthropics/healthcare repository divides informed consent into two subsections. One covers what participants are given, and the other covers how consent is carried out.

| | 10.1.1.1 | 10.1.1.2 |
|---|---|---|
| Title | Consent/assent and Other Informational Documents Provided to participants | Consent Procedures and Documentation |
| Main job | Demonstrate that the consent form contains all required regulatory elements | Describe how informed consent will be administered |
| Contents | A list of all consent and/or assent documents submitted with the protocol: forms, printed or web-based materials, phone scripts and related material | Proposed waivers or alterations, special circumstances, and surrogate consent for those unable to consent on their own behalf |
| Language and access | Special materials if needed, such as Braille, another language or audio recording | Plans for obtaining consent from speakers of languages other than English |

Language therefore appears on both sides. A translated form is a material described in 10.1.1.1, while the plan for obtaining consent from the person who reads it belongs in 10.1.1.2.

Only 10.1.1.2 carries a cross-reference. Where it describes consent plans and special considerations for children or other vulnerable participants, it should agree with Section 5.5, Strategies for Recruitment and Retention. It also covers re-consent when a child becomes an adult or is emancipated while the study is running.

Both subsections sit under 10.1.1, Informed Consent Process, which sets a shared standard. In obtaining and documenting consent, the investigator must comply with applicable regulatory requirements, with 45 CFR Part 46, 21 CFR Part 50 and 21 CFR Part 56 given as examples, and should adhere to ICH Good Clinical Practice (GCP).